After asking the reviewer model for shorter advice, a developer of a data-pipeline migration agent saw the number of consultations rise and considered reverting. The agent uses the advisor tool (beta, type `advisor_20260301`) on the Claude Messages API, letting an executor model consult a higher-intelligence advisor model. The line added to the user message was:

```text
(Advisor: please keep your guidance under 80 words. I need a focused starting point, not a comprehensive plan.)
```

Anthropic's testing showed the same pattern: this line raised how often the executor consulted the advisor, yet total cost still fell, since there were more consults but each was shorter. A higher call count alone is therefore no reason to remove it. For the strongest tradeoff between cost and quality, the developer should combine the line with system-prompt guidance telling the executor when to call the advisor.